**We're browsing the types in the Claude Messages API and keep seeing names ending in `Config` next to the computer mouse tools. What are those, and which goes with which?**

They are per-tool config overrides objects for the `computer` toolset, and each one belongs to a single tool. `ComputerLeftMouseDownConfig` holds the config overrides for `left_mouse_down`, and `ComputerLeftMouseUpConfig` holds those for `left_mouse_up`. `ComputerMiddleClickConfig` goes with `middle_click`, `ComputerMouseMoveConfig` with `mouse_move`, and `ComputerRightClickConfig` with `right_click`. These are separate from the types ending in `Input`, such as `ComputerMouseMoveInput`, which describe the `input` of a call, and from those ending in `ToolUseBlock`, such as `ComputerMouseMoveToolUseBlock`, which represent the call itself.